Can persistent memory be added to a Claude Managed Agents (beta) session after the session has been created? No. Attachment happens only while the session is being created, so a developer has to know the store's ID before making that call. The create request names the memory store (persistent memory scoped to the workspace) by placing this object in the `resources[]` array:

```json
{"type": "memory_store", "memory_store_id": "..."}
```

If an existing session lacks the entry, using the store means creating a new session that includes it.